Before leaving for the weekend, a freelance developer set one Claude Code session to write code and another on the same laptop to review it, each answering the other. On Monday her usage was far higher than expected, although she had typed nothing.

The cause lies in a limit of cross-session messaging, the feature through which Claude sends text from one session to another (v2.1.224 or later on macOS, Linux and WSL 2; v2.1.234 or later on native Windows). Claude Code throttles message loops, but two sessions on the same machine that answer each other slowly enough not to be throttled can exchange thousands of messages without a prompt from the user. Each delivered message counts toward usage.

To stop such an exchange, she ends one of the sessions or stops it from receiving messages by setting `crossSessionInbound` to `refuse`. For a background session, she attaches to it and runs `/stop`.